Deterministic answers that match the figures of an investment analytics platform are what Omega Point says users receive when they put questions to Claude in ordinary language. In the company's wording, the answers "tie out" to its platform. The claim applies to questions asked through the Omega Point connector for Claude, which covers areas such as intraday positioning, attribution and security screening.